# Self-test: pick the right `ant` feature

Each prompt describes a need when calling the Claude API with the Anthropic CLI (`ant`). Answers follow.

1. A request body keeps breaking because the JSON is typed by hand.
2. A long file must end up inside a request body.
3. A script runs on a machine without `jq` and needs one field from a response.
4. A list call must return no more than 100 results in total.
5. A command targets a beta feature that requires a header.
6. Requests must go to a different API host.

## Answers

1. Let `ant` assemble the body. It accepts typed flags or YAML on standard input, replacing the hand-written JSON that `curl` would need.
2. Reference the file as `@path`. The CLI inlines the contents, and this works both in stdin bodies and in structured flag values.
3. Add `--transform` with a GJSON path, an expression that selects fields from JSON. No external JSON tool is involved.
4. Use `--max-items 100`. The tempting answer, `--limit 100`, is wrong: list endpoints paginate automatically, and `--limit` sets only the page size used by the server.
5. Use the command's `beta:` prefix. The matching `anthropic-beta` header is set automatically.
6. Export `ANTHROPIC_BASE_URL` or pass `--base-url`. One caveat applies from `ant` 2.17.0: a request made with `--profile <name>`, which selects a stored profile, ignores the `ANTHROPIC_BASE_URL` variable.

Questions 4 and 6 share a trap, since in each a setting can be present and still not produce the intended result.